A field rep for an industrial equipment maker has three questions about a prospect's finances: how big is it, is it growing, and is it healthy?

The Financial Snapshot in the Sales / Business Development tear sheet of the partner-built S&P Global plugin (anthropics/financial-services on GitHub) answers them in one compact table of three rows at most:

```
| Metric | FY[prior year] | FY[latest] | YoY Change |
|---|---|---|---|
| Revenue | | | +X% |
| Gross Margin % | | | +X.Xpp |
| Employees | | | |
```

The columns show the prior fiscal year, the latest one and the year-over-year change. EBITDA, EV (enterprise value) multiples, the balance sheet and net income are excluded; a rep who needs deeper financials can request the equity research version. For private companies the table may hold only revenue and employees.